Out of habit, Wen reaches for PUT or PATCH whenever an existing record needs changing. He maintains a recipe-planning tool and must correct one saved entry, so he checks which method applies before writing the call. In the Memories (Amazon Bedrock) beta API on the Claude platform, Update a Memory is listed as a POST request:

```
POST /anthropic/v1/memory_stores/{memory_store_id}/memories/{memory_id}
```

Wen fills in `{memory_store_id}` with the ID of the memory store and `{memory_id}` with the ID of the memory he is changing. POST appears twice in this API, so the path decides the operation. With `/{memory_id}` at the end, POST updates that memory. Sent to the path that ends at `/memories`, POST is Create a Memory. Wen keeps the memory's ID on the end of his path.